An engineer at a sports analytics company maintains an inventory that lists each external URL path her match-report generator calls, along with the data handling terms for that path. She needs to know which rows the terms for her agent service belong to.

The generator uses Claude Managed Agents, which is in beta and requires the beta header `managed-agents-2026-04-01`. Its data handling terms have two parts. Managed Agents is not eligible for zero data retention (ZDR), with an exception for self-hosted Managed Agents under Legacy ZDR, and it is not eligible for HIPAA. These terms apply to three endpoints:

```
/v1/agents
/v1/sessions
/v1/environments
```

She records both statuses on all three rows. Next to `/v1/sessions` she notes that sessions are stateful resources and that transcripts persist until deleted.